**Changing the page size when listing telemetry destinations**

Twenty destinations per page is what the Claude API uses when an organization lists its telemetry destinations without asking for a different size. A script that prefers fewer round trips can raise the page size as high as 1,000, and one that wants only the newest destination can lower it to 1. The setting for this is the optional `limit` query parameter on the beta endpoint `GET /v1/organizations/telemetry_destinations`.